**Textbook passage: two settings in `output_config` and what each one governs**

An agent's token consumption has two dimensions. One is how carefully Claude thinks through any single step. The other is how much work accumulates over the agentic loop, the full run of steps Claude takes before it finalizes its output. Claude Platform offers a control for each. The effort parameter determines thoroughness of reasoning per step, and a task budget (beta) caps the total work across the loop. The two complement each other, so one request can carry both.

The following Claude API request, written with the Python SDK, streams a response from `claude-opus-5-6`:

```python
client = anthropic.Anthropic()

with client.beta.messages.stream(
    model="claude-opus-5-6",
    max_tokens=128000,
    output_config={
        "effort": "high",
        "task_budget": {"type": "tokens", "total": 64000},
    },
    messages=[
        {"role": "user", "content": "Review the codebase and propose a refactor plan."}
    ],
    betas=["task-budgets-2026-03-13"],
) as stream:
    response = stream.get_final_message()

print(response.usage)
```

Here `"effort": "high"` addresses the individual step, and the `task_budget` object addresses the loop as a whole. Once streaming completes, `stream.get_final_message()` returns the response, whose `usage` is printed.

Inside `task_budget`, `type` is always `"tokens"`. The `total` value, 64,000 in this request, is the number of tokens Claude can spend across the loop. Four kinds of content share it: thinking, tool calls, tool results and output. It follows that tool results draw on the same allowance as the text Claude writes.

A third field, `remaining`, is optional. It conveys the remainder of a budget from a prior request. The request above omits it, so it defaults to `total`. A client that decrements `remaining` while also resending the full history gives `claude-opus-5-6` an under-reported budget, which makes the countdown fall too fast and ends the work earlier than the budget permits.